Specificity matters in ICD-10 coding because shorter category header codes are only organizational groupings and are not valid for billing. To find out whether a breast cancer diagnosis carries the most specific code, an auditor or CDI (Clinical Documentation Improvement) specialist can view the whole family of related codes by typing into Claude, "Show me the hierarchy of breast cancer diagnosis codes to identify if we're using the most specific code". The feature behind this request is Claude's ICD-10 connector, which covers the 2026 diagnosis and procedure code sets.